`forceLoginOrgUUID` is a key in Claude Code managed settings, the settings an organization deploys to its developers' machines. If it is present but invalid, Claude Code permits no organization to log in until the value is fixed. Another managed key, `allowedAdminConsoleOrgUUIDs`, has its own fallback: an invalid value is treated as an empty list until it is fixed. Running `claude doctor` on the machine lists each invalid managed entry with its source and field.